**Q: I've been treating `predefined_agents` in Claude Managed Agents as one roster for the whole agent. Is that right?**

There are two rosters. In a `multiagent` block of type `multiagent_20261001`, `subagents.predefined_agents` names the saved agents your agent may delegate to, and `workflows.predefined_agents` names those a workflow may use. Each list starts empty, and putting an agent in one does nothing to the other. To make an agent usable both ways, list it twice:

```json
{
  "multiagent": {
    "type": "multiagent_20261001",
    "subagents": {
      "type": "enabled",
      "predefined_agents": ["agent_01J8XkN5uT3vHpLqRfWdY2"]
    },
    "workflows": {
      "type": "enabled",
      "predefined_agents": ["agent_01J8XkN5uT3vHpLqRfWdY2"]
    }
  }
}
```

Entries take the same forms in both lists and follow the same rules. Managed Agents is in beta, and this block type isn't available on Amazon Bedrock.